**A planning conversation: ticket routing and live chat on Claude Sonnet 5.6**

Two engineers own Messages API services that run without thinking today, and they are discussing a move to `claude-sonnet-5-6`, where thinking can't be turned off.

**Priya:** We have a ticket classifier and a live chat widget. Do they get the same treatment?

**Tomás:** They get the same extra room. At `low` effort, each needs `max_tokens` raised by about 1,024, since thinking uses output tokens. The recommendations differ. The classifier is recommended to move to Claude Sonnet 5.6. Chat and support workloads should be tested first, because replies can start later.

**Priya:** Suppose the test shows that customers wait too long.

**Tomás:** The options have an order. First, set `output_config={"effort": "low"}`. Effort controls how much the model thinks.

**Priya:** And if replies still lag at `low`?

**Tomás:** Second, prompt the model to think less. That can lower quality, especially on tasks that need reasoning, so we'd recheck the harder conversations.

**Priya:** Could we skip that and put chat on Claude Sonnet 5.5?

**Tomás:** Claude Sonnet 5.5 with thinking off comes last, only if neither earlier step is fast enough. If we end up there, the value to send is `"between_tools"`, which that model uses instead of `"disabled"`:

```python
client.messages.create(
    model="claude-sonnet-5-5",
    max_tokens=4096,
    thinking={"type": "between_tools"},
    output_config={"effort": "high"},
    messages=[{"role": "user", "content": "..."}],
)
```

**Priya:** Then I'll migrate the classifier with the larger limit and schedule the chat test separately.